Configuration integrity in Anthropic's guide "Zero Trust for AI agents" begins at the Foundation tier with version-controlled agent configurations: store them in version control systems, require review for changes, and maintain a history of all changes. The Enterprise tier, one level up, is signed configurations with deployment verification. Approved configurations are cryptographically signed, signatures are verified before deployment, and unsigned or invalidly signed configurations are rejected.